A study coordinator knows from past trials that some participants skip visits, stop taking their tablets or move away without notice. She asks the protocol team where the plan for those gaps belongs when the outcome is a secondary one. In the FDA clinical protocol template of the clinical-trial-protocol skill, in Anthropic's anthropics/healthcare repository, it belongs in Section 9.4.3, Analysis of the Secondary Endpoint(s).

For each secondary endpoint, the template asks how missing data will be handled, for example the type of imputation technique, if any, together with a justification. It also asks for the approach to outliers, to nonadherence and to participants lost to follow-up. Section 9.4.2 makes the same request for primary endpoints, so the team writes a missing-data plan in both places.